**Q: Which Claude for Legal skills give me a spreadsheet?**

Four skills in Anthropic's claude-for-legal repository are Excel-facing and produce workbooks, which the README describes as opening cleanly:

- `corporate-legal:tabular-review` writes a multi-sheet `.xlsx` file that includes a sources sheet.
- `litigation-legal:claim-chart` writes a claim chart laid out element by element, with citation columns.
- `corporate-legal:entity-compliance` writes the compliance register with deadline columns.
- `commercial-legal:renewal-tracker` exports the renewal register, sorted by cancel-by date.

Two of the four come from the `corporate-legal` plugin, while `litigation-legal` and `commercial-legal` supply one each. Like all output from the plugins, the workbooks are drafts for an attorney to review.